**Speed or completeness: which does Anthropic's orchestration mode prompt prioritize, and how big should each workflow be?**

Completeness. In the Claude API example, `MODE_ENTER` is the mid-conversation system message that switches the mode on, and it asks the model to "optimize for the most exhaustive, correct answer rather than the fastest one." Exhaustive does not mean maximal fan-out, though. The same message says to use the Workflow tool, which runs subtasks as parallel subagents, on every substantive task, "sized to the problem's natural decomposition rather than the maximum the tool allows." A task with four distinct parts calls for a workflow shaped around those parts, not one stretched to hit the subtask cap. Mid-conversation system messages need a supporting model and platform.